Deduplication on the activity `id`, paired with one of two recovery methods, protects window polling of the Compliance API Activity Feed on Claude Platform. The risk is that an activity indexed after its window has closed never appears in a later window, even when windows tile cleanly. Either widen every new window to overlap the previous one by a few minutes, or run a periodic reconciliation pass that re-queries an older window.